To learn when something happened, which policy categories are involved, what the status is, and whether any enforcement action was taken, your team reads one kind of record. To read the words of the prompt and response, it follows that record's references to a Transcript, the readable copy. The first record, which holds identifiers and those details but none of the prompt or response text, is the Safety Case in Anthropic's Enterprise Frontier Safeguards beta.